**Which server tool toggles invalidate system and messages caches**

A developer who wants steady prompt cache hits on a long system prompt and a growing message history should watch which server tools change from one Claude API request to the next. Two of them share a single rule. Turning web search on or off invalidates the system and messages caches, and the web fetch tool has an identical effect. An agent that offers web fetch only on selected turns therefore gives up those two caches every time it flips the tool's state.